An engineer at a language school is adding a "split into conversation groups" button to a web page that embeds Zoom meetings. She can't be sure every meeting will allow small groups, and she wants the page to find out before it tries.

For the Zoom Web SDK, the Zoom plugin's breakout-rooms reference (in anthropics/knowledge-work-plugins) recommends checking support before creating breakout rooms. The call is `ZoomMtg.BreakoutRoom.getBreakoutRoomOptions`, and the code should proceed only if `response.result.isSupportBreakoutRoom` is true:

```javascript
ZoomMtg.BreakoutRoom.getBreakoutRoomOptions({
  success: (response) => {
    if (response.result.isSupportBreakoutRoom) {
      // Proceed to create rooms
    }
  }
});
```

Her room-creation call, `ZoomMtg.BreakoutRoom.createBreakoutRoom`, belongs inside that `if` block. When the flag isn't true, the block is skipped and her page makes no attempt to create rooms for that meeting.